Not every item in a listing of a Claude Managed Agents memory store (public beta, persistent text files for agents) is a file. When the store is listed hierarchically, some items stand for directory-like nodes and hold nothing beyond a `path`. Those are `MemoryPrefix` entries, marked `type: "memory_prefix"`. Actual files come back as `Memory` entries, marked `type: "memory"`. Both kinds can arrive from the same Python SDK call, `client.beta.memory_stores.memories.list(store.id, ...)`.